If a Claude Managed Agents toolset sent without any permission policy ends up with `auto`, the explanation is the platform. The general API defaults are `always_allow` for the agent toolset and `always_ask` for MCP toolsets. One platform assigns `auto` to both kinds of toolset when the request names no policy, falling back to `always_ask` where `auto` isn't available. That platform is Amazon Bedrock, which provides the feature in beta for all models.